**Q: I think a trained scANVI model can fill in cell types for my unlabeled cells and even give probabilities. Have I got that right?**

Yes. The scRNA-seq integration reference in the scvi-tools skill of Anthropic's bio-research plugin pulls three outputs from a trained scANVI model, the extension of scVI that uses cell type labels. Calling `get_latent_representation()` returns the latent representation, which the example stores as `adata.obsm["X_scANVI"]`. Calling `predict()` returns predicted labels for unlabeled cells, and `predict(soft=True)` returns prediction probabilities:

```python
adata.obsm["X_scANVI"] = scanvi_model.get_latent_representation()

predictions = scanvi_model.predict()
adata.obs["predicted_cell_type"] = predictions

soft_predictions = scanvi_model.predict(soft=True)
```

The predicted labels are saved in an `adata.obs` column named `predicted_cell_type`.